The day-30 checkpoint in the hiring-screener skill, part of Anthropic's Small Business plugin, is an honest read on a new hire's fit against the rubric, the set of criteria that got them hired. The criteria stay the same, but now there is evidence from actual work. The skill's onboarding reference calls this the moment to address a mismatch, and says it is the moment most small and medium businesses (SMBs) skip and then regret at month six.